`[Company]_Historical_Financials_[Date].xlsx` is the file that Step 1 of Task 2 in Anthropic's initiating-coverage skill creates for a public company, as the foundation for the financial model. It has five sheets: "Historical Income Statement", "Historical Cash Flow", "Historical Balance Sheet", "Historical Metrics" and "Notes". The first three hold all line items of the respective statements for 3-5 years.